**Examples plus a style rule in Agent Skills**

The examples pattern in Agent Skills on Claude Platform can combine several input/output pairs with a closing one-line style rule. A commit-message Skill illustrates this with three pairs. The first pair and the final rule appear below:

````markdown
## Commit message format

Generate commit messages following these examples:

**Example 1:**
Input: Added user authentication with JWT tokens
Output:
```
feat(auth): implement JWT-based authentication

Add login endpoint and token validation middleware
```

Follow this style: type(scope): brief description, then detailed explanation.
````